**Filling in an MCP server's form on the user's behalf**

Suppose an MCP server asks Claude Code for a username through a form, and a hook should supply the value in place of the user. The hook takes the property names listed in the request's `requested_schema`, uses them as keys in a `content` object, and assigns the values. It prints the result and exits 0:

```json
{"hookSpecificOutput": {"hookEventName": "Elicitation", "action": "accept", "content": {"username": "alice"}}}
```

What reaches the server is `accept` plus those values. This is the `accept` action of Claude Code's Elicitation hook, the event that fires on mid-task input requests from MCP servers.